# Troubleshooting: MCP uploads and claimed work items in the Anthropic Python SDK

**`UnsupportedMCPValueError` appears while converting an MCP value.**
The helpers in `anthropic.lib.tools.mcp` turn Model Context Protocol (MCP) types into Anthropic API types. They raise this error when a value has no format that the Claude API supports. Audio content and an unsupported MIME type are two examples, so inspect what the MCP server returned.

**It is unclear how to upload an MCP resource as a file.**
Read the resource from the MCP session, then wrap it in `mcp_resource_to_file`. The helpers need `pip install anthropic[mcp]` and Python 3.10+.

```python
from anthropic.lib.tools.mcp import mcp_resource_to_file

resource = await mcp_client.read_resource(uri="file:///path/to/data.json")
uploaded = await client.files.upload(file=mcp_resource_to_file(resource))
```

**It is unclear where `handle_item()` gets its work item.**
`handle_item` belongs to the beta, async-only self-hosted environment worker and processes one item that has already been claimed. Given no arguments, it takes its values from `ANTHROPIC_WORK_ID`, `ANTHROPIC_ENVIRONMENT_ID`, `ANTHROPIC_SESSION_ID` and `ANTHROPIC_ENVIRONMENT_KEY`. The command `ant beta:worker poll --on-work` sets these four variables for the script it hands the item to.

**The item came from your own poller loop.**
With the `work` object in hand, supply the values directly:

```python
await client.beta.environments.work.worker(workdir="/workspace", tools=tools).handle_item(
    work_id=work.id,
    environment_id=work.environment_id,
    session_id=work.data.id,
    environment_key=environment_key,
    work_secret=work.secret,
)
```

The session ID comes from `work.data.id`, while the work ID is `work.id`. Iterate `client.beta.environments.work.poller(...)` with `auto_stop=False` in this arrangement, since `handle_item` stops the item itself.